# Troubleshooting: task budget support after moving to Microsoft Foundry

**Situation.** An agent uses task budgets, the beta Messages API feature that gives Claude an advisory token allowance for an agentic loop. It runs on Claude Opus 5.6, and the team is moving it to Microsoft Foundry. The developer needs to know whether the feature still applies.

**Check the hosting option first.** Microsoft Foundry comes in two forms, and their model lists for task budgets differ.

*Hosted on Azure* has the shorter list: Claude Opus 5.5, Claude Opus 5, Claude Opus 4.8, Claude Sonnet 5.6, Claude Sonnet 5.5 and Claude Haiku 5.5. Claude Opus 5.6 is absent, as are Claude Opus 4.7 and every Fable and Mythos model.

*Hosted on Anthropic* covers Claude Fable 5.2, Claude Mythos 5.2, Claude Fable 5.1, Claude Mythos 5.1, Claude Fable 5, Claude Mythos 5, Claude Opus 5.6, Claude Opus 5.5, Claude Opus 5, Claude Opus 4.8, Claude Opus 4.7, Claude Sonnet 5.6, Claude Sonnet 5.5 and Claude Haiku 5.5. Both forms of Claude Models on Google Cloud, Anthropic managed and Google managed, share this list.

**Resolution.** To keep Claude Opus 5.6 with task budgets on Foundry, use the option hosted on Anthropic. To stay on the Azure-hosted option, switch to a listed model such as Claude Opus 5.5.

**Check the header too.** Requests that set a task budget need the `task-budgets-2026-03-13` beta header.